**Four kinds of legal work that Claude can take on**

Legal teams spend many hours reading. Claude, a large language model (LLM), can summarize legal documents, pull out their key information and shorten legal research. The work that benefits includes contract review, litigation prep and regulatory work. It helps to sort these uses by what the team wants back.

*Faster review of many documents.* Reviewing a large collection by hand costs a great deal of time and money. Claude can read and summarize vast numbers of legal documents rapidly, which lowers both costs significantly. Due diligence, contract analysis and litigation discovery gain the most, because efficiency is crucial in each of them.

*Organized metadata.* Metadata here means the descriptive facts of a document: the parties involved, the dates, the contract terms or particular clauses. Claude can extract these automatically and sort them into categories. A large document set organized this way is easier to search, analyze and manage. Contract management, compliance checks and searchable databases of legal information are the typical uses.

*Research support.* Given large volumes of case law, statutes and legal commentary, Claude can analyze the material quickly and identify the precedents that are relevant. It can also extract the key legal principles.

*Condensed arguments.* Complex legal arguments can be summarized as part of the same research work. With the reading stage shortened, legal professionals have more time for higher-level analysis and for developing strategy.

A firm that is examining a company before an acquisition mainly needs the first use. A legal operations team that wants to find every agreement with a given counterparty needs the second. An attorney who is looking for precedent needs the third and fourth.